`/matter-update`, the event-logging skill in Anthropic's litigation-legal plugin, has a confirmation step that comes before anything is written. It tells Claude to show the user both the new entry for the matter's `history.md` and the YAML diff for the matter log, `_log.yaml`, and to ask: "Here's what I'll append and update. Good to commit?" The skill lists silently changing the log among the things it does not do, since every field change is shown to the user before the write.